Compromised agent identities will give AI-accelerated attackers the most leverage in two areas: credential access and lateral movement. That expectation belongs to Anthropic's Zero Trust for AI agents guide, and it shapes the guide's advice on detection. When a team checks which attacker techniques it can detect using the standard vocabulary of MITRE ATT&CK, coverage of those two areas should be prioritized.